A /manager-review skill made in Claude Cowork is built from the cycle documents that sit in the working folder at the time: the performance framework, the rating definitions and the review template. The folder supplies the context for the skill. When you replace any of those documents with newer versions, ask Claude to update the skill so that it reflects the current cycle.